One full re-write of the prompt was the price of a late change of mind in Anthropic's test: $0.80 USD for 100,000 tokens on Claude Opus 5.5, where a cache-reading turn paid $0.02 USD for input. It happened on the first turn added at 1 hour to a conversation already cached at 5 minutes. The prompt cache duration should therefore be set when a Claude conversation begins. To pick it, tally the time gaps between successive requests and apply Anthropic's rule for that pattern, preferring a model-specific rule to an any-model one.